**Q: Can I use Claude Code's Remote Control no matter which endpoint my Claude requests go to? I always thought it worked with any setup.**

It doesn't. Remote Control in Claude Code works only when you use Claude via `api.anthropic.com`. With any other setup, Claude Code stops you with this message, which it classes as an authentication error:

```
Remote Control is only available when using Claude via api.anthropic.com
```

If you see that line, check how your Claude Code session reaches Claude. The condition is about the endpoint, so Remote Control stays unavailable for as long as the session isn't using `api.anthropic.com`.